**How an owner keeps control of money and customer contact**

Before a payment goes out, a message is sent, or a post is published, the business owner using the Claude for Small Business plugin gives the go-ahead. Claude's part up to that point is drafting the work and staging it for review. A workflow can move to its own schedule later, if the owner comes to trust it and chooses to allow that. The starting arrangement, which applies to all of the plugin's workflows, is called approval mode.